Setting Templates is a group of four Zoom Phone endpoints in the Zoom plugin's granular scopes reference (anthropics/knowledge-work-plugins), which lists the OAuth scope for each Zoom API call. Adding, getting and updating a template use the resource `setting_template`, while listing uses `list_setting_templates`. Every scope below takes either the `:admin` or the `:master` suffix.

```
Add a setting template         phone:write:setting_template
Get setting template details   phone:read:setting_template
Update a setting template      phone:update:setting_template
List setting templates         phone:read:list_setting_templates
```